An agency that built a connector for a client's booking system reads that plugins are now the main way to extend Claude, and the account lead wonders whether standalone connectors and skills are being phased out. Anthropic said on September 25, 2026 that skills and MCP connectors would stay as building blocks and that the Claude directory would continue to list them. A plugin is made from exactly these parts, since it packages MCP connectors, Agent Skills, or both. Anthropic also described a later option: in the future, developers would be able to turn their connector listing into a plugin. That conversion was presented as something still to come, and no date was attached to it.